`read:compliance_org_data` gives read access to the Claude Enterprise Plugins API only while the Compliance API is on. With the Compliance API off, a `GET` request returns `400` when the key has this scope but neither `read:plugins` nor `read:org_audit`. The status differs for a key that has no organization of its own: such a key receives `404` on every request for as long as the Compliance API is off.